*Someone told me to "log a digest" for preserved thinking. A digest of what, the whole request body?*

No, hash the three parts that a `thinking` block's `signature` is bound to on Claude models with preserved thinking, such as Claude Haiku 5.5: the canonical `system` prompt, the `tools` keyed by name, and `messages` up to each replayed thinking block. Compute it client-side and log it with every request.

Then compare digests across a conversation. The request where the digest changed is the one that follows the edit to your history. This works without the `anthropic-thinking-prefix-mismatch` response header, which Anthropic has not published, which can be missed on streamed responses, and which a partner cloud's proxy is not guaranteed to forward.